Following one message batch through its life on Claude Models on Google Cloud (Anthropic managed) touches five IAM permissions. Submitting it with `POST /v1/messages/batches` takes `messageBatches.create`. Finding it through `GET /v1/messages/batches` takes `messageBatches.list`, and reading its metadata or results takes `messageBatches.get`; all three predefined roles, `roles/claude.viewer` included, hold those two. Stopping it with `POST /v1/messages/batches/{message_batch_id}/cancel` takes `messageBatches.cancel`, and removing it with `DELETE /v1/messages/batches/{message_batch_id}` takes `messageBatches.delete`. Creating, canceling and deleting are limited to `roles/claude.user` and `roles/claude.admin`.